Picture a session on a self-hosted Claude Managed Agents server that downloads 6 GiB over Git and then uploads 2 GiB through the same server, with no sandbox pickup in between. Both directions count toward one total, which now stands at the default cap of 8 GiB (`8589934592` bytes), so further Git requests get a `403`. A new pickup of the session by a sandbox restarts the tally at zero. The cap is `git.max_session_transfer_bytes` (`CMA_GIT__MAX_SESSION_TRANSFER_BYTES`). It accepts `0` for no limit and otherwise nothing smaller than `1048576`.